**Q: So Claude found a historical price for one of my unpriced transactions in TRES Finance. When it applies that price, how does it keep from messing up all my other transactions for the same token?**

It is told to narrow the date range. The tres-cost-basis skill in the TRES Finance plugin for Claude Code applies prices with `bulkFiatEdit`, a mutation that sets an asset's fiat unit price across a range of dates. For a looked-up historical price, the skill tells Claude to use that unit price and to set `startDate` and `endDate` to the same day as the transaction, so that prices on other transactions aren't overwritten. For a transaction on 2020-11-24 priced at $0.085 per token, the relevant variables would be:

```json
{
  "startDate": "2020-11-24",
  "endDate": "2020-11-24",
  "unitPrice": 0.085
}
```